`ref` is the string that tells a hillclimb eval report (claude-api skill, state schema v2) where an `Attachment` lives. Three forms are accepted: a path relative to the flow root, a `data:` URI, or a URL. For paths, file size decides the treatment. Those under 2 MB are inlined as `data:` at build time, and larger ones become a download chip in the report. The 2 MB threshold is stated for paths.